**Values of `processing_status` on a Claude Message Batch**

*I'm building a status badge for our Message Batches API jobs. I planned on labels like "queued", "running" and "completed". Is that what the API sends back?*

The API uses different values, so build the badge on the batch's `processing_status` field, which reports the batch's stage of processing. A newly created batch starts at `in_progress`. The field changes to `ended` once every request in the batch has finished processing and the results are ready. If you cancel a batch, it shows `canceling` right after the cancellation and later also reaches `ended`.

Don't label `ended` as "all succeeded". An ended batch can hold `errored`, `canceled` or `expired` results alongside `succeeded` ones.